A market research firm keeps an archive of the competitor briefs that Claude writes on a recurring basis. The developer's workaround is a manual download whenever somebody remembers, usually near the end of a quarter.

Waiting is risky because a user can delete a scheduled task at any time. Doing so deletes the sessions that its runs started, and the Compliance API cannot recover them. The Activity Feed records neither deletion, so it cannot trigger a last-minute save.

The firm, a Claude Enterprise organization, should export the transcripts it must keep on a regular schedule. The job authenticates with a Compliance Access Key that has the `read:compliance_user_data` scope, reads the remote session list, which returns cloud runs of Cowork scheduled tasks, and retrieves and stores the wanted transcripts. Most runs of Claude Code cloud scheduled tasks are not in that list.